**`user.interrupt` as the first step in stopping an agent**

`user.interrupt` is the event to send first, and by itself, when stopping an agent in Claude Managed Agents (beta). The model response stops immediately, but a tool call that is already running can complete first. Afterward the session becomes `idle`, unless a workflow run keeps it `running`, and your next message resumes it. The event reverses nothing: whatever the agent already did or sent stays done.